**Safety Cases API and administrative endpoints: URL and role**

The Safety Cases API (beta) on Claude Models on Google Cloud (Anthropic managed) is called at the base URL without the workspace. The same URL form serves the Activity Feed and the endpoints for workspaces, usage, cost, and rate limits. The platform has three predefined IAM roles, and `roles/claude.admin` is the only one of them that permits Safety Cases API calls. That restriction also covers usage calls and cost calls.